An owner in Claude for Government may set a member's seat tier or role by hand and later find the value replaced. To make the change stick, edit the group in the identity provider or adjust Group mappings in the organization's admin view. Manual values can be overwritten because the directory is the source of truth while directory sync, also known as SCIM provisioning, is connected.